**I'm new to the Enterprise Admin Console and can't find a field for deny rules or for blocking a model in Claude Code. Where do those go?**

Restrictions that have no console field go on the **Claude Code** page, which takes JSON in the same format as `managed-settings.json`. Open **Organization settings > Products > Claude Code**, enter the settings as a JSON object, and click **Save changes**:

```json
{
  "permissions": {
    "deny": ["Read(./secrets/**)"]
  },
  "deniedModels": ["claude-opus-4-6"],
  "disableWorkflows": true
}
```

This object denies reads of the `secrets` folder in the current directory, blocks the model `claude-opus-4-6`, and turns off workflows. The page accepts only a fixed list of settings, and Claude Code ignores any others.